**Q: Even with all the automation, a human still decides whether a spec moves on to build in Anthropic's AI-native SDLC playbook, yes?**

A: Yes, the playbook says a human teammate always makes this call. The product owner decides whether the spec (the requirements and design document, spec.md) and the intent (the proto-spec behind it, intent.md) progress to build. For anything the organization classes as higher risk, the product owner consults a technical lead. Accepting the spec is the event that starts the plan mode play in Stage 3: Build, where engineers begin Claude Code sessions in plan mode with the approved spec.md.